**Checklist: vetting an authentication library's account linking for Sign in with Claude**

Before you turn on a library's linking features for Sign in with Claude (beta), test its behavior against these questions. A wrong answer means you handle that part in your own code.

1. **Does it link by email automatically?** Allow that only if the library obeys every rule of Step 5, the step that creates or links the user's account. The same condition applies to an upsert keyed on the address.
2. **Does it normalize addresses?** It must not remove dots or cut off anything after a `+`. With an `email` claim of `ana+shop@example.com`, an account stored as `ana@example.com` doesn't match and must stay untouched.
3. **How does "add Claude to my account" begin?** A plain link fails. Browsers can be tricked into the wrong account, for instance through an emailed sign-in link, and linking Claude there would direct the user's future sign-ins to it. The entry point has to be a `POST` form.
4. **Is that form protected?** It needs cross-site request forgery (CSRF) protection using a token tied to the session, and other sites must not be able to show it in a frame.
5. **Can the user tell which account is being linked?** The form displays the account's verified email address.
6. **Which status code leaves the form?** Accept 302 or 303. Reject 307, which sends the form's contents on.
7. **Does your Content Security Policy restrict form targets?** Where a `form-action` directive exists, add `https://auth.claude.com` to it.